**I set `task_budget` on Claude Opus 5.6 and the run went over it. Isn't the API supposed to cut Claude off at that number?**

No, the API does not stop Claude at the budget. Task budgets, a beta feature of the Claude Messages API, are advisory: a soft hint and not a hard cap. Claude receives a running countdown of the tokens left in the agentic loop and uses it to prioritize work and finish gracefully.

Claude Opus 5.6, like other supported models, might occasionally go past `task_budget` when it is partway through an action that would be more disruptive to interrupt than to complete. Treat the number as a pacing target. The limit that is actually enforced on output tokens is `max_tokens`, which applies to each request.